Knowledge-synthesis, a skill in Anthropic's enterprise-search plugin, ranks which version Claude should prefer when the same information exists in multiple sources. Completeness comes first, authority second and recency third. The skill writes the order as follows:

```
1. The most complete version (fullest context)
2. The most authoritative source (official doc > chat)
3. The most recent version (latest update wins for evolving info)
```